A newly promoted retail store manager dreads dealing with an underperforming associate. He hopes Claude can settle whether to fire the person and then somehow spare him the meeting.

The termination-review skill in Anthropic's employment-legal plugin does neither, and it lists both among the things it does not do. It does not make the termination decision: "It checks the decision." It also does not have the conversation: "The manager does that."

What the skill offers is a review before the decision is final. It has Claude scan for high-risk flags, research final-pay timing and required notices for the employee's jurisdiction, examine severance and release, and check the documentation. According to the plugin's README, every output is a draft for attorney review. Telling the associate remains the manager's job.